# Runbook: a nightly summary job on Claude Message Batches (PHP)

This job summarizes the day's support threads with `claude-opus-5-6`, using Message Batches in the Claude API PHP SDK. Each thread becomes one request in a batch, labeled with an ID such as `thread-101`. The work has three stages, each built on one method of `$client->messages->batches`.

**Stage 1: submit.** `create(requests: [...])` sends the batch and returns a batch object. Log `$batch->id` right away, since both remaining stages take it as their argument.

```php
$batch = $client->messages->batches->create(requests: [
    ['customID' => 'thread-101', 'params' => ['model' => 'claude-opus-5-6', 'maxTokens' => 1024, 'messages' => $thread101]],
    ['customID' => 'thread-102', 'params' => ['model' => 'claude-opus-5-6', 'maxTokens' => 1024, 'messages' => $thread102]],
]);
```

**Stage 2: wait.** Call `retrieve($batch->id)` repeatedly and stop once `processingStatus` equals `'ended'`. The 60-second pause is this job's own choice.

```php
while ($client->messages->batches->retrieve($batch->id)->processingStatus !== 'ended') {
    sleep(60);
}
```

**Stage 3: collect.** `resultsStream($batch->id)` yields the result entries. For each succeeded one, the job prints the ID and the stop reason, which PHP exposes in camelCase as `$entry->result->message->stopReason`.

```php
foreach ($client->messages->batches->resultsStream($batch->id) as $entry) {
    if ($entry->result->type === 'succeeded') {
        echo $entry->customID, ': ', $entry->result->message->stopReason, "\n";
    }
}
```

**For the on-call reader.** Seeing `thread-102` printed above `thread-101` is normal. The order of results is not guaranteed, so an entry's place in the output says nothing dependable about its origin. Trace a line back to its thread through the ID at the start of the line. A thread that is missing from the printed list may have a result type of `'errored'`, `'canceled'` or `'expired'`, which this loop skips.